**Opening a new litigation matter uniformly**

Two files, matter.md and history.md, are written and the log is appended to when a new matter goes through intake in Anthropic's Claude for Legal. The aim of this step is a uniform intake for each new matter. It is triggered with `/litigation-legal:matter-intake`, the command of the Matter Intake agent in the `litigation-legal` plugin.